A treasury analyst wants his weekly cash summary drafted without having to ask for it each Monday. Claude's scheduled tasks handle work that repeats on a regular timetable.

He sets one up by describing the task to Claude and saying how often it should run. Claude proposes a schedule, he reviews the proposal, and he clicks Schedule. If Claude doesn't propose one, he opens Scheduled, clicks New task, and then chooses Create with Claude.

Two cautions apply. These tasks run when no one is watching, and Claude's safety guidance says not to schedule tasks that access sensitive files. Scheduled tasks also have their own approval mode, and a new one may be set to act without asking, so he should open the task after creating it and check its mode.